# Troubleshooting end-customer ZDR on Claude Platform

These entries are for companies that offer zero data retention (ZDR) to their customers (end customers) and mark the eligible ones on their user profiles, using the `platform-efs-attestation-2026-11-05` beta.

## Workspaces still show standard retention after the terms were accepted

Your organization might not have Legacy ZDR, which is required for separating traffic by workspace. Check the setting of a new workspace on the Claude Console's Data retention page at platform.claude.com/data-controls/retention. Workspaces in an organization without Legacy ZDR have standard data retention, and acceptance of the **Platform Zero Data Retention terms** doesn't alter that by itself. Ask your Anthropic account team about getting it before you separate traffic.

## Marking returns `400` with a list ID that used to work

Anthropic may have retired that version of its eligibility list, the list that you match end customers against. A retired version's `elst_` ID is rejected with `400`. Match the end customer again, this time against the newest version, and use that version's ID in the mark. A missing beta header also causes a `400`, so check the header too.

## It's unclear whether the local list is current

Each time Anthropic adds or removes companies, the list gets a new version. Send the first request of the API list download again and compare its ID with yours. If they differ, download the new file and apply it to the end customers who have no mark yet.

## Requests still use ZDR after the mark was removed

This is expected, because removing a mark has no effect on how you send requests. Stop sending that end customer's requests with ZDR yourself. In future removals, do that first and clear the mark second.